**Q: Can I list participant payment as a benefit in a protocol built on the clinical-trial-protocol skill's FDA template?**

No. Section 2.3.2 Known Potential Benefits of the template, part of Anthropic's anthropics/healthcare repository, states that payment to participants is not considered a benefit, whether it serves as an inducement to participate or as compensation for time and inconvenience. Providing incidental care doesn't count as a benefit either. What the section does ask for is any physical, psychological, social, legal or other potential benefits to individual participants or to society in general that result from participating in the study. It should address both immediate potential benefits and long-range potential benefits.